**With raw HTTP calls I check the status code after each request. Do I do the same with the Anthropic PHP SDK?**

Catch exceptions instead. When the Claude API returns an error response, meaning a 4xx or 5xx status, the Anthropic PHP SDK throws a subclass of `Anthropic\Core\Exceptions\APIException`. It does the same when it can't connect to the API at all. Since both kinds share that parent class, one `catch` handles them:

```php
use Anthropic\Core\Exceptions\APIException;
use Anthropic\Messages\Model;

try {
    $message = $client->messages->create(
        maxTokens: 1024,
        messages: [['role' => 'user', 'content' => 'Hello, Claude']],
        model: Model::CLAUDE_OPUS_5_6,
    );
} catch (APIException $e) {
    // connection failure, or a 4xx or 5xx response
}
```